# Timeline: one customer, from first click to unlinking

Brightwater Logistics uses a vendor's route-planning tool and wants the tool's Claude usage charged to its own Claude organization. The vendor offers Linked billing, a beta feature of Claude Platform OAuth on the Claude API.

**January.** The vendor creates a user profile for Brightwater, a record in the vendor's Claude organization that represents this one customer. Priya, who holds the Billing role in Brightwater's Claude organization, clicks "Link your Claude organization" in the tool and approves the app on Claude's approval page. The Admin role would have served equally well. She also sets a monthly spend cap for the app. The link produces a connection, which ties Brightwater's organization to the user profile.

**April.** A busy month pushes usage up to Priya's cap. The Claude API starts refusing requests billed to Brightwater. The same refusals would appear if Brightwater's whole organization hit its monthly spend limit.

**June.** Priya takes a job elsewhere. Billing carries on, because the connection is the organization's and never was hers personally.

**September.** Brightwater unlinks the app. Anthropic sends the vendor no notice, and requests billed to Brightwater are now refused because the connection is over. A vendor has to check for itself whether each customer remains linked.

The vendor could have ended the connection too. An Admin of the vendor's organization can unlink a customer in the Claude Console, and the vendor's back end can end a connection through the API. A few less common causes exist as well.